**Code review: a weekly usage job on the legacy Usage and Cost API**

The job belongs to a Claude Console organization and already runs on the legacy API, so the review keeps it there; a new integration would use the beta Usage and Cost Analytics API. The goal of the change is to compare fast mode with standard usage for two workspaces. The submitted cURL request:

```bash
curl "https://api.anthropic.com/v1/organizations/usage_report/messages?\
starting_at=2025-01-08T00:00:00Z&\
ending_at=2025-01-15T00:00:00Z&\
bucket_width=1d" \
  -H "anthropic-version: 2026-10-21" \
  -H "x-api-key: $ANTHROPIC_ADMIN_KEY"
```

**Correct so far.** This is a valid request for seven days of daily usage, with the range and bucket width in the query string and an Admin API key in `x-api-key`.

**No speed breakdown.** Nothing here separates fast mode from standard traffic. Add `group_by[]=speed`. A filter such as `speeds[]=fast` would keep only one of the two valid values, `standard` and `fast`, so grouping suits a comparison better.

**No workspace filter.** Add `workspace_ids[]` once for each workspace, taking the IDs from the List Workspaces endpoint or the Claude Console. Restricting by key works the same way with `api_key_ids[]`, using IDs from List API Keys.

**Missing header.** An integration should identify itself with `User-Agent`, which helps Anthropic understand usage patterns.

The revised request:

```bash
curl "https://api.anthropic.com/v1/organizations/usage_report/messages?\
starting_at=2026-02-01T00:00:00Z&\
ending_at=2026-02-08T00:00:00Z&\
workspace_ids[]=wrkspc_01JwQvzr7rXLA5AGx3HKfFUJ&\
workspace_ids[]=wrkspc_01XYZ789ABC123DEF456MNO&\
group_by[]=speed&\
bucket_width=1d" \
  -H "anthropic-version: 2026-10-21" \
  -H "x-api-key: $ANTHROPIC_ADMIN_KEY" \
  -H "User-Agent: YourApp/1.0.0 (https://yourapp.com)"
```